A developer on a news summarization product added her AWS KMS key in the Claude Console, then hit a KMS access error when she tried to put it on a workspace. She wonders why the failure came at this point.

On Claude Platform on AWS, attaching a customer-managed encryption key (CMEK) checks the key with one encrypt call and one decrypt call. A problem in the key policy, the JSON document controlling access to the key, therefore shows up at attach time.

Compare the policy with its requirements. It should allow the service principal `aws-external-anthropic.amazonaws.com`, keep `aws:SourceArn` on both service principal statements, and omit `aws:SourceAccount`, because Anthropic's calls send only the source ARN. If the `StringEquals` entry lists workspaces, it needs this workspace's compartment ID, shown under **Encryption key** on the Data retention page.